Ported line by line from Python to TypeScript, a used-car listing analyzer stopped exiting when the agent finished. The cause is one keyword. In the Python loop that follows dynamic workflow runs in Claude Managed Agents (beta), `break` inside `match event.type` leaves the enclosing `for`, so no label is needed. In TypeScript, a bare `break` inside `switch (event.type)` exits only the switch, and the code moves to the next event. Labelling the `for await` statement and naming the label in the finishing cases fixes it:

```typescript
loop: for await (const event of stream) {
  switch (event.type) {
    case "workflow_run.created":
      openRuns.add(event.workflow_run_id);
      break;
    case "workflow_run.status_ended":
      openRuns.delete(event.workflow_run_id);
      break;
    case "session.status_idle":
      if (openRuns.size === 0 && event.stop_reason.type === "end_turn") break loop;
      break;
    case "session.status_terminated":
      break loop;
  }
}
```

Only two places use `break loop`: an `end_turn` idle with no run open, and session termination. `openRuns` is the set of unfinished run IDs.